Whenever a mobile banking team releases a new internal plugin, someone adds it by hand to the access settings that their Claude Enterprise organization keeps for Claude Tag. Releases get missed, and the developer who owns the release pipeline wants it to perform the update.

The Claude Tag API gained that ability on December 3, 2026. It could read and replace both the plugins and the GitHub repositories in an Access bundle. The endpoints were in beta for Claude Enterprise organizations and use this beta header value:

```
experimental-claude-tag-2026-10-21
```

The two operations are read and replace, so the pipeline can read the bundle's current plugins, add the new one to what it read, and send the result as the replacement. The same approach suits the bundle's GitHub repositories when the team creates or retires one.